Before a release, Rafael asks his Claude Agent SDK app, written in Python, to "check the authentication module." He has defined a specialist reviewer with its own instructions, but the answer comes straight from the main agent and the specialist never runs.

Claude decides on its own when to spawn a subagent, a separate agent instance that handles a focused subtask. When it completes a task directly instead of delegating, one fix is explicit prompting, which means mentioning the subagent by name in the prompt. Rafael's agent is registered as `code-reviewer`, so he changes one argument in his `query()` call:

```python
prompt="Use the code-reviewer agent to check the authentication module"
```

The name in the sentence matches the key he used in the `agents` option. A second fix is a clear description on the subagent that explains exactly when to use it.